**Q: What exactly is in the per-request check that Claude Tag's self-hosted Agent Proxy sends to Anthropic?**

Before forwarding an HTTP or HTTPS request from a session in a self-hosted environment, the proxy (public beta, run in your own network) sends Anthropic a description of it. That check includes the method, scheme, host, port, path, and content length. It also carries a random request ID, the features the proxy supports, and a credential for the session.

By default, the check goes further. It contains the whole query string and every header the proxy doesn't remove, together with its value. That covers cookies, and it covers API keys sent in headers other than `Authorization`. If a tool passes its key in a custom header, Anthropic receives that value under the default settings.